`BetaEnvironmentDeleteResponse` is the object that the Claude API's beta Delete Environment endpoint returns after deleting an environment. It has three fields. `type` is always `"environment_deleted"`, which is also its default. `environment_id` is a string holding the environment identifier. `id` is a string with the same identifier, but it is deprecated in favor of `environment_id`.